Nightly, an event-ticketing chatbot renews the tokens of every venue that pays for its own Claude usage. The developer caches the app's signed JWT at startup and stamps expiry times after the response arrives.

Those tokens come from Linked billing, part of the Claude Platform OAuth beta, where each customer's access token can bill only that customer. Both habits break its refresh rules. The client assertion, the JWT that authenticates the app, is read from its file again for each refresh. Expiry is counted from when the refresh was sent, by adding `expires_in` and `refresh_token_expires_in`. The request also leaves out `scope`. In Python:

```python
request = {
    "grant_type": "refresh_token",
    "refresh_token": tokens.refresh_token,
    "client_id": CLIENT_ID,
    "client_assertion_type": "urn:ietf:params:oauth:client-assertion-type:jwt-bearer",
    "client_assertion": Path(os.environ["CLIENT_ASSERTION_FILE"]).read_text().strip(),
}
issued_at = int(time.time())
response = httpx2.post("https://auth.claude.com/v1/oauth/token", json=request,
                       timeout=httpx2.Timeout(10, connect=2))
body = response.json()
expires_at = issued_at + body["expires_in"]
refresh_expires_at = issued_at + body["refresh_token_expires_in"]
```